Claude's fetch tool in Claude Tag is outside the reach of domain entries, the allow and block rules in a Bundle, when the environment is hosted by Anthropic. Entries act only on requests that go through Agent Proxy. Pages opened with the fetch tool, plain HTTP requests and some package installs answer to the environment's network access setting instead. Keeping the fetch tool and plain HTTP requests away from a blocked host therefore also requires an environment that doesn't allow the host. The Claude Tag API is in beta and limited to Claude Enterprise organizations.